**Our company runs two Claude Enterprise organizations. Who issues the credential for IP allowlist automation, and will a single key handle both lists?**

The primary owner issues it, by creating an Enterprise Admin API key in claude.ai. Where the key is created matters: it has to be made inside the organization whose IP allowlist you intend to manage, and it reaches that organization's list and no other.

One key therefore won't cover both of your lists. Each organization needs a key created in it by its primary owner. Every such key also needs a suitable scope, which is `read:ip_allowlist`, `write:ip_allowlist` or `read:org_audit`. The IP allowlist Admin API is in beta, so raw requests carry `anthropic-beta: admin-ip-allowlist-2026-10-22`.